**I've stored OAuth credentials in a vault. In Python, how do I get a Claude Managed Agents session to use them for its MCP tools?**

Hand the vault's ID to the session at creation through `vault_ids`. The parameter takes a list of vault IDs, so wrap the ID in brackets even when there is only one. With `agent`, `environment` and `vault` already created, the Python SDK call is:

```python
vault_session = client.beta.sessions.create(
    agent=agent.id,
    environment_id=environment.id,
    vault_ids=[vault.id],
)
```

This is the way a session in Claude Managed Agents (beta) references stored OAuth credentials for MCP tools that require authentication. Token refresh is managed by Anthropic on your behalf.